C Vijayakumar, CEO and Managing Director at HCLTech, commented on the company's partnership with Anthropic in the October 21, 2026 announcement. "Few technology companies combine the scale of a global systems integrator with the product depth of an ISV," he said, using the abbreviation for independent software vendor. In his view this gives HCLTech a rare advantage in securely engineering and deploying agentic AI at scale, and the Anthropic partnership further strengthens those capabilities.